Practical fixes to a feed or to merchandising are the goal of one review offered by Pinterest Ads Optimizer - Automations.app, a Claude marketplace plugin whose skills are read-only. That review looks at Shopping ads, product groups and Pinterest Catalogs. In the plugin's list of included skills on claude.com, it appears under the name `pinterest-ads-catalog-shopping`.